Getting data from an open Microsoft Excel workbook over to Paycor's AI-powered WISE Assistant has a dedicated skill, and it applies only in Claude for Excel. Claude for Excel is the Claude add-in that runs inside Excel, where the workbook is open and there is no file access. The skill that the Paycor WISE Assistant plugin provides for this case is `send-excel-data-to-wise`, and it isn't meant for use outside that add-in.